Help desk technician Rob gets a ticket from an accountant who has rerun the Claude Code installer on Windows four times. Each run of the PowerShell installer fails with `The process cannot access the file`, meaning it couldn't write to `%USERPROFILE%\.claude\downloads`. Usually a previous attempt is still running, or antivirus software is scanning a partial download there.

Rob sends the steps in order:

1. Close every other PowerShell window that is running the installer.
2. Wait until antivirus scans let go of the file.
3. Delete the downloads folder, then run the installer once more:

```powershell
Remove-Item -Recurse -Force "$env:USERPROFILE\.claude\downloads"
irm https://claude.ai/install.ps1 | iex
```

The first line clears the Claude Code downloads folder, and the second starts a fresh install. Running `claude --version` in a new terminal confirms the result.